**We already have our own custom agents. Does adopting PR Review Toolkit mean dropping them?**

It doesn't. The README of the PR Review Toolkit plugin, which bundles six pull request review agents, says it can be combined with project-specific agents, meaning the custom ones your project already has. The README names one other companion that the plugin works well with: build-validator, which runs the build and tests before review. In that pairing, build-validator goes first, and the toolkit's agents, such as code-reviewer and pr-test-analyzer, then do the reviewing.